cURL's `-G` flag, combined with `--data-urlencode`, passes query parameters to the Compliance API local session list for Claude Enterprise. The request below uses the Compliance Access Key and asks for up to 100 sessions from users' machines created at or after the start of July 1, 2026 UTC.

```bash
curl --fail-with-body -sS -G \
  "https://api.anthropic.com/v1/compliance/apps/sessions/local" \
  -H "x-api-key: $ANTHROPIC_COMPLIANCE_ACCESS_KEY" \
  -H "anthropic-version: 2026-10-21" \
  --data-urlencode "created_at.gte=2026-07-01T00:00:00Z" \
  --data-urlencode "limit=100"
```